**Q: I ran `/big-bets` in Claude Code and it quit with "Your organization doesn’t allow this upload". I never asked it to upload anything. What's going on?**

Some `/big-bets` runs, which have Claude find and rank high-value jobs in a cloud session, need to upload your repository, and the confirmation dialog tells you when that's the case. While your organization has the **Allow self-hosted environments** setting turned on, a run that needs that upload stops with `Your organization doesn’t allow this upload`.

The fix is to make the upload unnecessary. Push the repository to github.com, install the Claude GitHub App on that repository, and run `/big-bets` again.